It is the evening before a workshop, and Aisha, a career coach, has finished an interview-practice app with Claude. Twenty attendees need it tomorrow morning, and she has never put software online.

Her app is a Claude-powered artifact: it was built in the Claude app and interacts with Claude through an API. Anthropic's July 25, 2025 article says that once such an app is ready, it can be shared instantly through a link, with no deployment process needed. The capability covers building, hosting, and sharing directly in the Claude app, so there is no separate step to put it online.

Aisha sends the link to her attendees. When they use the app, they authenticate with their existing Claude accounts, and their API usage counts against their own subscriptions.